**Decision guide: model, effort and timing in Claude Code**

Anthropic's on-demand webinar "Maximizing Value from Claude Code" states that one completed task can come out at two very different costs, and that the difference depends on how a person uses Claude Code. Two of its topics bear on a common moment in a session: a result falls short, and the user considers changing a setting.

**Question 1: Which dial should move?**

The webinar describes the model and the effort level as separate dials and offers a simple heuristic for each one.

| What went wrong | Change to make |
|---|---|
| The model didn't know enough | Pick a larger model |
| The model didn't try hard enough | Raise the effort level |

A shortfall in knowledge therefore points to model size, and a shortfall in trying points to effort.

**Question 2: Is this the right moment?**

Both of those changes have a side effect on prompt caching, the mechanism that keeps a session's history costing less than the ordinary input price. According to the webinar, three changes break the cache in Claude Code: switching the model, altering the effort level and changing fast mode. The webinar teaches how to identify these changes and the right moments to make them, so that the history stays cached.

**Taking the two together**

The heuristic identifies which setting fits the problem, while the caching advice governs its timing. A user who decides on a larger model or on higher effort is choosing a change that the webinar lists as breaking the cache.